A freight brokerage's onboarding script creates Claude's settings for each new customer channel in Slack, but two steps remain on a manual checklist: giving Claude a login for the tracking service, and choosing which web domains it may or may not reach.

Both steps can move into code with the Claude Tag API, a beta for Claude Enterprise organizations that manages Claude Tag, Claude's teammate role in Slack. A Claude Tag Bundle is a named set of access to the organization's tools, and the API changes a Bundle's service credentials and its allowed or blocked domains. Credential endpoints come with credential types and limits. Domain endpoints come with match fields and limits. The developer should check those types, fields, and limits before writing requests.

The API also attaches the Bundle to a channel or workspace. Making changes requires an Enterprise Admin API key with `read:claude_tag` plus `write:claude_tag`.